**Q: How many applications does a company file through a vendor's link, and what if it has zero Claude organizations?**

One. When a software vendor asks you to apply to Anthropic for zero data retention or Enterprise Frontier Safeguards (EFS, in beta), you submit a single application in the Verification Portal for the whole company, however many Claude organizations it has. With several, you pick the one that applies before opening the link.

With none, open the vendor's link, create an organization there, and select **Company or organization**. An individual account can't apply, and your sign-in needs a work email address on your company's domain. The application is meant for established organizations that Anthropic can verify from public records.